**Q: Which launch-your-agent files correspond to which parts of the Managed Agents architecture?**

The launch-your-agent skill maps the three-part Claude Managed Agents architecture one-to-one onto the files of its build kit and the cards of its overview page, `agent-overview.html`:

- The **brain** (model plus harness) becomes `agent.json`, shown as the Agent, Tools and Skills cards.
- The **hands** (the sandboxed execution environment, with its packages and networking) become `environment.json`, shown as the Environment card.
- The **session** corresponds to each run, started by the founder, a cron or their app. It becomes `LAUNCH.md` / `deployment.json`, shown as the Deployment card plus the header's Planned/Launched status.

The interview answers decide the contents, and the build-kit files are the founder's editable copy.